`MEMORY.md` is the index file of auto memory, the Claude Code feature in which Claude writes notes for itself that carry across sessions. While auto memory is on, Claude Code loads the start of this index when a session begins: the first 200 lines or the first 25KB, whichever limit comes first. To keep the index concise, Claude moves detailed notes out of it and into separate topic files in the same memory directory.